**Reopening a conversation that is already at work**

Mei, a data analyst, started cleaning a survey dataset with Claude Code in the morning. Later she wants to pick the conversation up again, so she runs `/resume` in agent view and chooses it. Claude Code answers with a message containing `running in a background agent`.

The conversation she picked is currently running as a background session. When this text appears after `/resume` in agent view, Claude Code leaves her two ways forward. She can use that background session and carry on the work there. Alternatively, she can stop the background session and then try `/resume` again. Mei still wants the cleaning job to finish, so she goes to the background session. Had she preferred to resume the conversation herself, stopping the background session would have come first.